Reading work and lead work go to different Claude models when a wiki is built and queried with default settings. Extractors, the resolver, analyzers, the organizer and analysts all read, and they are assigned `claude-haiku-5-5`. Two roles get `claude-sonnet-5-5` instead: the lead agent and the baseline that answers from raw documents. This is the default assignment in Anthropic's knowledge-wiki quickstart for Claude Managed Agents, located at `managed-agents/knowledge-wiki` in the anthropics/claude-quickstarts repository, and environment variables can change it.